A freelance developer named Tomás has a working function that fetches a forecast for a pair of coordinates. He wants an AI model to be able to call it, and he needs a way to state its name, its inputs and its output shape.

The TypeScript SDK for the Model Context Protocol (MCP) does this with `server.registerTool`, called on an `McpServer` instance. It takes three arguments: the tool's name, a configuration object and an async handler.

```typescript
server.registerTool(
  "get_forecast",
  {
    title: "Get Weather Forecast",
    annotations: weatherToolAnnotations,
    description: "Get weather forecast for a location.",
    inputSchema: z.object({
      latitude: z.number().min(-90).max(90).describe("Latitude of the location"),
      longitude: z.number().min(-180).max(180).describe("Longitude of the location"),
    }),
    outputSchema: forecastOutputSchema,
  },
  async ({ latitude, longitude }) => {
    // fetch and return the forecast
  },
);
```

`weatherToolAnnotations` is an object of hints for host applications, such as `readOnlyHint: true`, and `forecastOutputSchema` describes the returned data. Tomás defines both beforehand and moves his fetching logic into the handler.